StringSchema describes a text field in a Model Context Protocol (MCP) elicitation request, where a tool asks the user for information on demand. As defined in SEP-1034 (created 2025-07-22, Final), its `type` is `"string"` and every other field is optional. The proposal newly added `default`, and `format` accepts four values. The TypeScript interface is:

```typescript
export interface StringSchema {
  type: "string";
  title?: string;
  description?: string;
  minLength?: number;
  maxLength?: number;
  format?: "email" | "uri" | "date" | "date-time";
  default?: string; // NEW
}
```

This reflects the design as accepted, and the current MCP specification is authoritative.